TypeScript code that swaps API keys for a single Claude API call behaves differently once `@anthropic-ai/sdk` reaches v1 and API version `2026-10-21`. The client's key now leaves as a bearer value, so the old override sits in a separate header and both keys are transmitted. A real swap needs the other key written as `Bearer <key>` into `Authorization` within the `headers` request option.

```typescript
// Both keys go out in v1
headers: { "X-Api-Key": otherKey }

// Sends otherKey for this request
headers: { Authorization: `Bearer ${otherKey}` }
```